Claude Opus 5 has thinking on by default in the Claude API. A request that omits the `thinking` parameter runs adaptive thinking, exactly as if it had sent `{"type": "adaptive"}`. This differs from Opus 4.8 and Opus 4.7, where leaving out `thinking` meant that the model did no thinking. On Claude Opus 5, the explicit adaptive setting is therefore optional.